**Rolling back a change to a custom Claude skill**

A team that updates one of its custom skills for Claude may later find that the change was a mistake, or may need to trace how the skill evolved. Both needs are covered, according to the Claude Cookbook notebook "Building custom Skills for Claude", published October 15, 2025: changes can be tracked over time and rolled back if needed. The feature that keeps this history and allows a return to an earlier state is skill versioning.